A tutoring marketplace emails teachers a link to approve a Claude connection. Teachers who open it the next morning see an error page at `auth.claude.com`, and the marketplace's callback logs show nothing.

The link carries a stale `request_uri`. In Claude Platform OAuth (beta), the back end first sends its authorization parameters in a pushed authorization request (PAR) to `https://auth.claude.com/v1/oauth/par` and receives a `request_uri`. That value lasts 10 minutes and works once. When it has expired or was already used, `auth.claude.com` displays an error page and doesn't redirect the browser, so no `error` parameter ever reaches the app.

Recovery means starting over with a new pushed authorization request. The marketplace can point its email at its own page and create the request when the teacher clicks, so the `request_uri` is fresh.